Which platform gives the widest model choice for summarizing old turns and keeping new ones intact? Six Opus models (Claude Opus 4.6, 4.7, 4.8, 5, 5.5, 5.6), four Sonnet models (Claude Sonnet 4.6, 5, 5.5, 5.6), four Mythos models (Claude Mythos Preview, 5, 5.1, 5.2), three Fable models (Claude Fable 5, 5.1, 5.2) and Claude Haiku 5.5 add up to 18, more than any other platform lists. That platform is the Claude API, and the feature is keep-tail compaction, a Messages API beta enabled by `compact-2026-09-04`.